**Q: Can I filter Notion rows where the title begins with a certain word? And does that work on an email column too?**

Yes to both. The Notion API reference in the notion-api skill of Anthropic's claude-tag-plugins repository lists eight filter conditions for `title` properties: `equals`, `does_not_equal`, `contains`, `does_not_contain`, `starts_with`, `ends_with`, `is_empty` and `is_not_empty`. The one you want is `starts_with`. Properties of type `rich_text` support the same eight.

Properties of type `url`, `email` and `phone_number` also use text conditions, so an email column can be filtered in the same manner. Filters go in the `filter` field of the body of `POST /data_sources/{id}/query`, keyed by the property's name and type.